**Why an `http://localhost` MCP server cannot be provided to Claude Code users**

An administrator who tries to give Claude Code users an MCP server at a plain `http://` address will see the entry dropped, even when that address is `localhost`. Only `https://` URLs are accepted. The transport is limited as well: an entry declares `http` or `sse` as its `type`, and writing `streamable-http` counts as `http`, just as it does in a project `.mcp.json` file. These two rules govern entries in the `managedMcpServers` managed setting, which Claude Code supports from v2.1.259.